**When to wait and when to contact a connector's provider**

Some scan problems with a Model Context Protocol (MCP) skill in Claude Code call for retries first, and others go straight to the connector's provider. A retry after one minute, another after 15 minutes, and then a request that the provider check for things like an unsupported `.zip` archive is the sequence for `scan of this skill has no result yet`. Telling the provider is the step to take for `scan stopped this version`.